**`$e->response` in the Claude API PHP SDK**

`$e->response` is the property of a caught exception where the response headers can be read after a Claude API call fails. In the PHP SDK, a successful call exposes headers through `->raw`, for example `$client->messages->raw->create([...])`. On an error, the exception is the place to look instead, and `$e->response` is what a `catch` block consults to see which headers came back.